**Walk me through the hops of one request in a Claude Platform MCP tunnel, Anthropic to my server and back.**

Before any request, cloudflared (the connector in your network) has already opened a connection to the tunnel edge, a set of Cloudflare edge servers. A request then follows this path:

1. Anthropic's back end sends the MCP request to the tunnel edge over outer mTLS.
2. The edge carries it over the already open connection to cloudflared.
3. cloudflared passes it to the proxy, Anthropic's routing container in your network.
4. The proxy routes it by hostname to the upstream MCP server, your server on the private network.

The response returns along the same path, reversed. MCP tunnels are a research preview feature.